**Q: What are the usual mistakes in agent system prompts, according to plugin-dev?**

The plugin-dev plugin's system prompt design guide (`system-prompt-design.md`) names three common pitfalls, each with an example and a reason.

The first is vague responsibilities, such as "Help the user with their code", "Provide assistance" and "Be helpful". These are not specific enough to guide behavior.

The second is missing process steps, as in "Analyze the code and provide feedback." In the guide's words, the "Agent doesn't know HOW to analyze."

The third is undefined output, as in "Provide a report." Here the agent doesn't know what format to use.

The guide follows each one with a corrected version: specific responsibilities, a clear process and a defined output format.